**Q: A broad search gives huge output. Can `Grep` results be fetched a chunk at a time?**

Yes, with two optional integer inputs. In the Python Agent SDK, the `Grep` tool's `head_limit` restricts the output to the first N lines or entries, and `offset` skips the first N lines or entries before `head_limit` is applied. This input skips 50 and then returns up to 50 more:

```python
{
    "pattern": "TODO",
    "output_mode": "content",
    "head_limit": 50,
    "offset": 50,
}
```

The output tells you what took effect. `appliedLimit` is present when `head_limit` actually truncated the result, and `appliedOffset` is present when an offset was applied.